Help with Instagram Reels work, from early concepts, hooks, scripts and storyboards through pacing, captions, covers and accessible editing, is available as one bundle in the Claude marketplace. The same bundle extends to production briefs, series, Insights analysis and creative tests. It holds 12 instruction-only skills in total, and the plugin is listed under the name Instagram Reels Skills - Automations.app.